Months ago, a game studio retired the record of its old build server's identity provider in its Anthropic organization. The server is now back in service, and a DevOps contractor tries to edit the retired record to give it a new address. The request fails with HTTP 400.

That record is an archived federation issuer. In the Claude API, a federation issuer is an external OIDC identity provider that the organization trusts. The Update Federation Issuer endpoint, `POST /v1/organizations/federation_issuers/{federation_issuer_id}`, cannot update an issuer that has been archived, and it returns 400 when asked to. Changing the request body won't help, because the obstacle is the archived state itself. The fix is to create a new federation issuer with the settings the contractor wants.